`client.beta` is the entry point in the Python SDK for the three Claude Managed Agents resources supported on Amazon Bedrock (beta):

```python
client.beta.agents
client.beta.sessions
client.beta.memory_stores
```

These correspond to agents, sessions and memory stores. The TypeScript SDK writes the third as `client.beta.memoryStores`. Other Claude Managed Agents guides describe the Claude API and may show different names; on Amazon Bedrock, use these.